**Worked example: linking a Console organization to a Claude Team plan**

Dana is an Owner on her company's Claude Team plan, which has verified domains and single sign-on (SSO) configured. The company also has a Claude Console organization, administered by Ravi, and wants it to share the Team plan's parent organization, the entity that stores SSO settings.

Ravi first tries platform.claude.com/settings/identity. Access would indicate that the Console organization was already linked and SSO already configured. He can't reach the page, so Dana, as an Owner on the Team plan, initiates a merge.

On claude.ai she clicks "Invite" under Merge Organizations and pastes the Console organization's ID into the search, which doesn't find it. Search matches organization names, not IDs, and the list shows limited results, so she types a distinctive part of the name and the organization appears. Had it stayed hidden, she would have checked for a member whose email is outside the verified domains, or for membership in another parent organization.

She selects it, clicks "Next", reviews the member count and clicks "Invite". The Console organization's Admins/Owners get the email "Parent Organization Update: New Member Organization Proposed", and the proposal has 14 days to be approved.

Dana holds no role in the invited organization, so two approvals are needed. An Owner or Primary Owner of the invited organization accepts at claude.ai/settings/join-proposal. An Owner or Admin of an organization already under the parent approves through the email link or from Organization settings > Organization and access > Pending Organizations. If Dana were also an Admin/Owner in the invited organization, one approval would do.

For provisioning users, the merged Console organization can choose Invite only or JIT. SCIM is unavailable to it because it joined a Team plan's parent.